**Briefing: Anthropic's June 2025 remote MCP announcement and the Linear integration**

**What happened.** Anthropic announced on June 18, 2025 that Claude Code works with remote MCP servers. MCP servers expose tools and resources for Claude Code to access. The remote option lets developers personalize their coding experience by connecting tools and data sources, with no local servers to manage.

**Availability.** Support was already available in Claude Code when the announcement was published.

**Featured partner.** One integration that Anthropic highlighted is the Linear MCP server, which lets Claude Code work with the context of a developer's active projects. Tom Moor, Head of Engineering at Linear, described it in these words: "Linear's MCP integration brings Linear projects and issues directly into Claude Code."

**Linear's view of the benefit.** Moor continued: "With structured, real-time context from Linear, Claude Code can pull in issue details and project status—engineers can now stay in flow when moving between planning, writing code, and managing issues. Fewer tabs, less copy-paste. Better software, faster." This assessment is Linear's own, quoted by Anthropic.

**Where to begin.** Anthropic directed readers to two places. The documentation covers getting started, and the MCP directory offers recommended servers to explore.